`work.id`, `work.data.id` and `work.secret` are the fields that a drain loop reads from a claimed work item in a Claude Managed Agents self-hosted environment. They hold the work ID, the session ID and the per-session work secret, in that order. The Go SDK exposes the same values as `item.ID`, `item.Data.ID` and `item.Secret`, and a Go loop takes the environment ID from `item.EnvironmentID`. These values become the work ID, session ID and secret arguments of the item handler (`handle_item` in Python, `HandleItem` in Go).